Readable labels can go on both levels of credential storage in Claude Managed Agents (beta). A vault, the store for MCP (Model Context Protocol) server credentials, might be named after a person, such as `'Alice'`. A credential kept in that vault gets a label of its own, such as `"Alice's Slack"` for a Slack login. The PHP SDK spells the argument the same way in both places: pass `displayName` to `$client->beta->vaults->create` for the vault and to `$client->beta->vaults->credentials->create` for the credential.